# Design note: the boundaries of automatic continue in Claude Code

Automatic continue lets Claude Code (v2.1.234 or later, in interactive sessions signed in with a claude.ai subscription) resume a task by itself once a usage limit resets. Work may then run while nobody is watching, and several rules bound when that happens.

**Disabling is easier than enabling.** You can turn off **Continue automatically at usage limit** in `/config`, set `autoContinueAtUsageLimit` to `false` in user settings, or run `/config autoContinueAtUsageLimit=false`, even with `-p`. The `key=value` shortcut can't switch it on again, and the reason is that the setting grants unattended execution.

**The wait belongs to one conversation in one place.** It ends, with the task left unfinished, when you change accounts through `/login`, clear or rewind the conversation, `/resume` a different session, or `/teleport` one in. Relaunching through `/tui` or `/restart` ends it as well, as does handing the session to Claude Desktop, a background session, or the cloud.

**Hooks still apply.** A `UserPromptSubmit` hook can block the continuation prompt that Claude Code sends after the reset. That block, or any failure before the prompt reaches the model, ends the wait. Claude Code says that the continuation didn't run, and the task resumes when you send a prompt.

**Some waits need a person to start them.** Claude Code doesn't begin waiting on its own in Remote Control or agent team teammate sessions, or when the reset lies more than 24 hours ahead, as a weekly limit's can. It also holds back on an Opus or Sonnet limit while you run a model from outside that family, since your next turn may not hit that limit. Model settings such as `opusplan` that run plan mode on the limited family aren't given this exception.